**Adding a new hire to the unscreened group**

A wedding-photography marketplace leaves its test engineers out of prompt screening. When a new engineer joins, the developer searches the screening settings for a place to type the person's name and finds none.

Inference hooks, the Claude Enterprise feature that routes requests to your AI security server for a verdict, exclude roles rather than individuals. With **Limit by role** on under **Who is inspected**, you choose roles in the selector whose placeholder reads **Select roles to exclude**. Changing that list requires identity management permission. Who holds each role is handled on the roles admin page, reached through **Manage roles**, so the new engineer is assigned the role there and must be set to **Custom roles**.

The exclusion list starts empty. With nothing in it, every governed request is inspected, unless **Inspect** is set to **Only selected roles**.